Whether your Claude Console organization has already been granted access decides your next move. If it has, signing in to the Claude Console and switching to that organization is the step to take. If it hasn't, get in touch with the Anthropic account team, which takes the access requests for self-hosted Claude Managed Agents.